**Got "Automatic continue stopped after repeated usage-limit hits" in Claude Code. What now?**

You've reached the cap. Claude Code (v2.1.234 or later, in interactive sessions signed in with a claude.ai subscription) resumes a task by itself after a usage limit resets, but only three times. After the third automatic continuation it stops and shows the `Automatic continue stopped after repeated usage-limit hits` notification. The same three-continuation cap covers a `/goal` or a session-scoped scheduled task that spans several reset windows.

To decide the next step, run:

```
/rate-limit-options
```

Choosing a wait from that menu resets the count, and so does sending another prompt.